**Alone, then together: testing several Claude API latency changes**

The alone-then-together method handles several candidate latency changes to a Claude API workload in two stages. First, each change is measured by itself against the current setup. Second, the changes that helped are combined and measured as a group. The second stage is needed because the effects of separate changes don't simply add up.